An architect at a gym-membership software company is choosing where to run a new Claude concierge so that gym chains can decide who stores their safety data. Her shortlist has Amazon Bedrock and Claude Models on Google Cloud (Google managed). The company has a Business Associate Agreement (BAA) with Anthropic from another product line.

That agreement affects both options. Enterprise Frontier Safeguards (EFS), the feature that sends customers' safety data to a bucket the vendor or customer holds, can be offered in beta on both platforms, but for a company with a BAA with Anthropic it's not currently available on either one. On Claude Platform the test is different: accepting the terms gives access only to organizations that don't process protected health information (PHI), BAA or not. Her company needs Anthropic's approval to offer EFS in any case.